**Opt-in details and legal status, briefly?**

*Evaluating Resumable Messages on the Claude API. How does a request turn it on, and what status does it have?*

Its status is beta. A request opts in with two things: the header `anthropic-beta: resumption-2026-10-08` and a `resumption` parameter whose type is `enabled`. In the request body that parameter reads:

```json
"resumption": {"type": "enabled"}
```

With both in place, a long response can pause and return a resumption token that a later request uses to continue it. Because the feature is in beta, Anthropic provides it under your agreement, such as the Commercial Terms of Service, together with the Beta Services section of the Service Specific Terms.